Claude Cowork is the product that T. Rowe Price's investment professionals turn to in the research area of the firm's investment process. They ask it to synthesize complex information. As described in the September 10, 2026 announcement by T. Rowe Price and Anthropic, handing over this synthesis leaves the professionals more time for analysis and debate. Research is one of three areas in which the firm uses Claude.